**Who needs to hear that the accounts are connected?**

A legal-drafting software vendor runs Claude through two AWS accounts and one Google Cloud project, and it wants to send user profile IDs. Its developer linked all three in Anthropic's Verification Portal, working from the organization that creates the company's user profiles. Every account's page shows **Linked**, and she wonders whether anything remains.

One follow-up does remain, and it is a message to a person. When the reason for linking is to send user profile IDs, you tell your Anthropic account team which accounts or projects you linked.

She writes to the account team and names both AWS accounts and the Google Cloud project, so that the list covers everything she connected for this purpose.